World Wide Technology (WWT) connects Claude to company data through two intake paths, as described in Anthropic's case study. Structured data comes in through endpoints, and unstructured data comes in through a dedicated platform. Both paths feed MCP servers, and those servers sit behind gateways that control who can see what. The case study says that access to Claude was only half of WWT's rollout, because a tool that cannot reach company data cannot do much of the company's work.